**Q: What default timeouts does the Zoom plugin's Linux meeting bot config use, and how often does it check the schedule?**

A: In the Meeting SDK Bot (Linux) guide of the Zoom plugin, a partner-built Claude plugin in anthropics/knowledge-work-plugins, the C++ `BotConfig` struct that holds the bot's settings sets two timeouts. SDK authentication times out after 10 seconds, and a single join attempt times out after 30 seconds. Polling is a fallback: if a webhook is unavailable, the bot polls the meeting schedule every 30 seconds. All three values are in milliseconds:

```cpp
int schedule_poll_interval_ms = 30000;
int auth_timeout_ms = 10000;
int join_timeout_ms = 30000;
```